**`WebSearch` permission rules**

`WebSearch` is the tool name you write in Claude Code permission rules to control web searches. Rules for this tool take no specifier, the parenthesized qualifier seen in a rule such as `Agent(web-fetch)`. A bare `WebSearch` entry under `allow` or `deny` is the only form. This settings file allows the tool:

```json
{
  "permissions": {
    "allow": ["WebSearch"]
  }
}
```